To cut maintenance, an infrastructure administrator named Priyanka considers baking everything from her test machines into the production image, including the small script that saves Claude's answers for the smoke test.

That script should stay out. In Claude Code self-hosted environments (public beta on Team and Enterprise plans), the end-to-end capture Stop hook, `e2e-stop-hook-capture.sh`, belongs only on runners serving the test environment. It writes every session's final reply to disk whenever `E2E_REPLY_DIR`, the reply directory given to the runner, exists.

On a throwaway CI runner that behavior is harmless. In a production-environment runner image, the variable might be set by accident, and the hook would then save the final reply of every session. Priyanka installs the hook on her test runners and leaves it out of the production image.